A release-notes generator reaches GitHub through an MCP server. To save tokens, the developer postponed loading that server's tools, and the agent then stopped using the repository tools at all.

The setting on Claude Platform's MCP connector that defers a server's whole toolset is this fragment:

```text
default_config: {defer_loading: true}
```

Deferred definitions load only when needed, and the tool search tool is how Claude finds them. Anthropic tested this on a model earlier than Claude Haiku 5.5, Sonnet 5.5, Opus 5.5 and Fable 5.2. Deferring a public GitHub MCP server's toolset cut the run cost at the same accuracy. With the toolset deferred and no tool search tool in the request, no run called the server's tools.

That second result matches the developer's symptom. The repair is to keep the setting and add the tool search tool to the same request, so the deferred toolset is paired with a way to load it.